**Matching a prompting need to a method**

Someone trying to prevent hallucinations, meaning made-up information, should let the model say "I don't know." For reasoning that can be inspected, the method is chain of thought with structured output, while step-by-step reasoning in general can come from chain of thought or from extended thinking in Claude 4.x. Work with several complex stages suits prompt chaining, where each prompt's output feeds the next. Getting a particular output format takes examples, explicit format instructions or prefilling the reply's start. Anthropic sets out these five pairings as a table in "Best practices for prompt engineering for 2026," dated November 10, 2025.